**Q: We already run HashiCorp Vault. Can a self-hosted Claude Managed Agents server store the credentials our agents use there, or is only AWS supported?**

HashiCorp Vault is supported, and AWS is only one of four choices. A self-hosted Claude Managed Agents server can keep vault credentials in any of these secret managers:

- AWS Secrets Manager
- Google Cloud Secret Manager
- HashiCorp Vault
- Azure Key Vault

Watch the overlapping names. "Vault credentials" is the Managed Agents term for stored credentials that your agents use, such as the credential the server puts in the `Authorization` header of a call to an MCP server. The term does not imply HashiCorp's product, so a team on Azure Key Vault or Google Cloud Secret Manager has vault credentials too.